Hana administers Claude Code for a small analytics team. She wants a script to run whenever Claude queries the database through the team's plugin, so she put the server's name, `db`, in a hook matcher. The hook never fires.

A matcher that holds only the server name never matches. Tools that come from an MCP server declared in a Claude Code plugin follow the pattern `mcp__plugin_<plugin>_<server>__<tool>`. With a plugin called `my-plugin`, a server called `db` and a tool called `query`, the full name is:

```
mcp__plugin_my-plugin_db__query
```

Single underscores separate `plugin`, the plugin name and the server name, while double underscores follow `mcp` and precede the tool name. Hana should write that complete string in the hook's `matcher`. It is also the name to use when she writes a permission rule for the tool.